**Decision Guide: What to Ask the Polywhaler Plugin for Claude**

The Polywhaler plugin gives Claude data on whale trades, the large trades on Polymarket and Kalshi. The right area to ask about depends on the question.

**If the question concerns one trader,** ask about the wallet. Claude can report the trader's record, the positions that are open and those that are closed, and the score history. It can also show clusters of wallets that appear to belong to a single trader.

**If it concerns the top-ranked wallets as a group,** ask for Smart Money data. That covers wallets ranked by Smart Money Score, their purchases, and net whale flow by category. Polywhaler's listing says such scores are algorithmic estimates from public trading activity. They are neither findings about any person nor financial advice.

**If it concerns where the activity is,** ask about markets. Events can be ranked by whale volume or by their buys with high trade scores, the 0 to 100 scores given to single Polymarket buys. The same area includes positions built from many smaller fills, Polymarket's crypto price markets, the Black Swan tail-risk radar and The Prophet's daily briefings.

**If it concerns the price of Bitcoin,** ask for Polywhaler's hourly forecast. It is fitted to Polymarket and Kalshi price markets and comes with its source markets and history.

**If it concerns wallets you already follow,** ask about your watchlist, which shows those wallets and where they agree. Claude can follow or unfollow wallets for you only if you allowed this when connecting.